Kenji is adding recall to a tutoring agent. His first attempt saved notes about each learner, but he still had to paste them into the opening message of every new session.

The guided demo in Anthropic's Agent SDK workshop shows a complete pattern on the Claude Agent SDK for Python, made of two complementary pieces. The first is a tool that writes: the agent calls `save_memory(category, note)` to persist something. The second is a hook that reads. A hook is a Python callback that fires automatically on an SDK lifecycle event, and this one is attached to `UserPromptSubmit`, which fires whenever a user message is about to go to the model. It reads the stored memories and injects them into the model's context.

Kenji had built only the writing half. The tool lets the agent choose what to remember; the hook makes the remembered notes arrive automatically.